**Claude Enterprise Admin API: spend limits**

The Claude Enterprise Admin API gives a Claude Enterprise organization programmatic control over spend limits. With it, an administrator can cap each member's usage credit spending over a recurring period, see where each member's limit is inherited from, and review or act on members' requests for a higher limit. The API is in public beta. It is available only to organizations on Enterprise plans that have usage credits enabled, and the Primary Owner can enable usage credits under Billing settings in Claude.